**Every one of our customers looks eligible for Enterprise Frontier Safeguards. Can I attest once and enable it across our AWS Organization?**

No. As an Enterprise Frontier Safeguards (EFS) platform on Amazon Bedrock, serving Claude to your own end customers, you attest to each end customer's eligibility separately, however many of them qualify. EFS belongs only on the Bedrock projects of eligible end customers, each isolated in a project of their own.

Enabling EFS for the whole AWS account or AWS Organization has two costs. It defeats the per-customer isolation that the setup depends on, and it can make requests that don't name a linked project, meaning one linked to a user profile, fail with a 400 error. Keep EFS off at the account level and turn it on project by project.